**A teammate insists `high` is both the default and the ceiling for effort on Claude Opus 5.6. Is that right?**

It's wrong on both counts. Effort, the setting that controls how much Claude Opus 5.6 thinks, has five levels: `low`, `medium`, `high`, `xhigh` and `max`. A request that doesn't set one runs at `medium`. Two levels, `xhigh` and `max`, sit above `high`. You choose a level through `output_config` in the Messages API, shown here in the Python SDK with the default written out:

```python
response = client.messages.create(
    model="claude-opus-5-6",
    max_tokens=4096,
    messages=[{"role": "user", "content": "Compare two caching strategies"}],
    output_config={"effort": "medium"},
)
```

If your teammate wants `high`, the request has to say so. The 4096 output limit is low, so revisit it before you reuse this call.